**`Marketplace source '<source>' is blocked by enterprise policy`. What now?**

Claude Code shows that line when you run `/plugin marketplace add`, `update`, or an install, and the source of the marketplace (the catalog that plugins come from) isn't permitted by your organization. Your administrator set either `blockedMarketplaces` or `strictKnownMarketplaces` in managed settings, and this source falls on the wrong side of that policy.

You have two ways forward. Ask your administrator to allow the source you want, or add one of the allowed sources that the message lists. Read the rest of the message before you write to anyone, because the extra text, such as `Allowed sources: <list>`, indicates which kind of policy blocked the source.